Lucía is the only DevOps person at a small agency, and she has been pasting `gcloud` commands into her own script to stand up a Claude Code sign-in service on Google Cloud.

Reference assets for Claude apps gateway already cover this work. They live in `examples/gateway/gcp` of the `anthropics/claude-code` GitHub repository and automate the Cloud Run track:

* `setup.sh`, an idempotent `gcloud` provisioner that walks the full Cloud Run path, from enabling APIs through the first deploy
* `terraform/`, the same deployment as infrastructure-as-code
* `gateway.yaml.example` and a `Dockerfile` for the distroless runtime image

The config example and the `Dockerfile` apply to both Cloud Run and Google Kubernetes Engine (GKE), so Lucía could keep them if she moved to a cluster. All of these assets are working examples, not a supported production artifact, so she reviews `setup.sh` and adapts it to her environment before running it.